At a subscription meal company, one analyst, Beatriz, answers every "how many signups last week?" message by hand and rebuilds the same report each Monday. Meanwhile the on-call developer copies Sentry errors into the incident channel one at a time.

Both chores map to Claude Tag connectors, which give Claude its own credential for a tool so it can act there from Slack channels. Connecting a data warehouse such as BigQuery, Snowflake or Redshift lets Claude answer data questions with charts in the thread and produce recurring reports. Connecting a monitoring tool such as Sentry, Datadog or PagerDuty gives it logs, metrics, and errors for debugging and incident work. Read access is recommended for both categories. The company's admin adds the warehouse for Beatriz's requests and Sentry for incidents, each with a read-only credential created for Claude.